A `400` error naming `cache_control`, returned by a gateway that rejects a marked request, triggers a retry in Claude Code. The request is re-sent with the caching marker moved off the system context block that Claude Code appends mid-conversation and onto the last conversation message. The marker remains there until Claude Code exits. From then on the block bills as uncached input, and the conversation stays cached.